**Someone told me that any `_meta` prefix containing "mcp" is off limits. Does that rule out `com.example.mcp/`?**

No, `com.example.mcp/` is not reserved. In the Model Context Protocol (MCP) specification 2026-07-28, the reservation depends on the second label of the prefix, meaning the second dot-separated part before the slash. A prefix is reserved for MCP use when that second label is `modelcontextprotocol` or `mcp`.

These prefixes are all reserved:

- `io.modelcontextprotocol/`
- `dev.mcp/`
- `org.modelcontextprotocol.api/`
- `com.mcp.tools/`

In `com.example.mcp/`, the second label is `example` and `mcp` comes third, so you may use that prefix for your own keys in `_meta`, the field where MCP clients and servers attach additional metadata.